A custom transport for the Model Context Protocol (MCP), revision 2026-07-28, comes with two levels of obligation. Its implementers MUST preserve the JSON-RPC message format, the MCP message patterns, and the per-request metadata model, in which each request carries its own protocol version and client capabilities. The transport SHOULD also document how connections are established, how messages are framed, and how cancellation works, to aid interoperability.